`tools/tfcompat/seeds.json` is a file in the anthropics/terraform-provider-anthropic repository that needs a new entry whenever a contributor adds a provider setting for AWS or Google Cloud to the Anthropic Terraform provider. It belongs to tfcompat, the provider's breaking-change check, which receives the file's path through its `-seeds` flag:

```sh
go run -C tools/tfcompat ./cmd/tfcompat -seeds "$PWD/tools/tfcompat/seeds.json" "$PWD/../base" "$PWD"
```